**Q: We usually answer new leads within a few hours. That should rate as green in the growth-pulse skill, shouldn't it?**

No, a few hours rates yellow under the defaults. The growth-pulse skill in Anthropic's small-business plugin measures response speed as the median time to first response. Green means under 1 hour, yellow means 1 to 24 hours, and red means over 24 hours. The skill's thresholds file says response speed deserves attention out of proportion to its size, and it gives two reasons: inbound leads go cold fast, and it is the cheapest thing on the list to fix. The file presents these cutoffs as small-business defaults that should be tuned to the owner's actual targets.